# Questions and Answers: Data Handling in Claude for PowerPoint

**What does the add-in send to Anthropic?**
When a user signs in to Claude for PowerPoint with a Claude account and connects directly to Anthropic, the add-in sends the conversations, including content that Claude reads from the presentation and any files the user attaches.

**How long are inputs and outputs kept?**
They are deleted on the backend within 30 days of receipt or generation, apart from the cases outlined in Anthropic's privacy article "How long do you store my organization's data?". Data stays cached for a number of hours after deletion so that users can access context in recently closed presentations.

**Does an organization's custom retention setting change that?**
No. Claude for PowerPoint does not inherit custom data retention settings.

**Where is the chat history that users see?**
It lives locally in the browser, in IndexedDB storage. It does not sync across devices, and it remains after the add-in is reinstalled or the user switches between Claude add-ins.

**Does clearing history erase everything?**
Clearing from Settings is possible at any time, but only the browser copy goes away. Messages and attached files that Anthropic keeps are not deleted.

**Is activity recorded in Enterprise audit logs?**
It is not included there.

**What about the Compliance API?**
The Compliance API and Enterprise audit logs are separate features. For Enterprise organizations that have the Compliance API enabled, Claude for PowerPoint sessions are included in it. No additional setup is required, and the same Compliance Access Keys apply.